Sessions, memory, settings, and other Claude Tag data are all gone for good once Terraform destroys a Slack channel's resource in Anthropic's provider. A team that wants a record of, say, its incidents channel has to export the transcripts before running that final apply. To match transcripts to the right channel, look for the identifier they use to name it, which is the channel's agent ID. Only Claude Enterprise organizations can use the Claude Tag API involved here, and it is in beta.